**Ed25519 key in key.pem, TXT record is live. Login command for MCP Registry DNS auth?**

Pull the private key out of `key.pem` with OpenSSL and hand it to `mcp-publisher`:

```bash
MY_DOMAIN="example.com"

PRIVATE_KEY="$(openssl pkey -in key.pem -noout -text | grep -A3 "priv:" | tail -n +2 | tr -d ' :\n')"
mcp-publisher login dns --domain "${MY_DOMAIN}" --private-key "${PRIVATE_KEY}"
```

Set `MY_DOMAIN` to the domain whose apex holds the TXT record, and run this only after the record has propagated. The Ed25519 route needs OpenSSL 3.0 or later. On macOS the system `openssl` binary is LibreSSL, so install OpenSSL 3 with `brew install openssl@3` and call it by path: `/opt/homebrew/opt/openssl@3/bin/openssl` on Apple Silicon or `/usr/local/opt/openssl@3/bin/openssl` on Intel. The official MCP Registry is in preview.